**Q: I read a lot of trial write-ups that open with a pile of percentages and no context. How does Anthropic's Clinical Trial Forecast skill try to avoid that?**

Its report style guide, in the anthropics/life-sciences repository, controls both the opening and the size of each paragraph. Every section and every paragraph must begin with a plain-language sentence saying what it establishes and why it matters, before any number appears. The aim is that a reader never meets a number without knowing which trial it comes from and why it is being brought up.

On size, a paragraph makes one point in 2–4 sentences and then stops. A paragraph that runs past five sentences or carries more than three numbers is split, or its numbers are moved into a table.